Matching live telemetry from Cowork or Claude Code with the session transcripts retained by Anthropic is possible through a join on organization and user identifiers. Those identifiers are present on both sides. One side is the stream of OpenTelemetry (OTEL) events sent to your own infrastructure as activity occurs, and the other is the set of records that Anthropic's Compliance API returns.